**Questions and answers: privilege and citation risk in `/demand-draft` letters**

These answers describe the rules of the `/demand-draft` skill, the demand-letter drafting skill in the litigation-legal plugin of Anthropic's claude-for-legal repository.

*What limits apply to the Re: line?*
Two. It has to be concise, and it cannot reveal privileged strategy.

*Can a citation the user supplied be trusted without checking?*
No. Citations drawn from the intake or from the seed doc (the house template) are treated the same way as `[CITE:___]` placeholders: unverified until a human has run them through a citator.

*What does the verification pass look for?*
Before sending, each case, statute and regulation is checked for three things: accuracy, good-law status and subsequent history. The check uses a legal research tool, namely Westlaw, CourtListener, Trellis, Descrybe or the firm's own platform.

*Why is the skill strict about this?*
It states: "Fabricated or misquoted citations in sent demand letters and filed documents have resulted in sanctions."

*With limited time, which citations come first?*
Those whose origin tag includes `verify`, meaning `[web search — verify]` and `[model knowledge — verify]`. According to the skill, these carry a higher risk of fabrication than citations retrieved through a research tool.

*May the origin tags be removed or merged to tidy the draft?*
The skill tells Claude never to strip or collapse them. Its reason is that they are "the signer's fastest signal about which citations to verify before the letter goes out."